`client.beta.sessions.events` is the namespace in the Anthropic TypeScript SDK (anthropic-sdk-typescript) that handles the events of a beta Managed Agents session. It has three methods, `list`, `send` and `stream`, and each one takes the session's identifier, `sessionID`, as its first argument, followed by an object of request parameters. In the signatures below, `client` is the SDK client.

```
client.beta.sessions.events.list(sessionID, { ...params })
client.beta.sessions.events.send(sessionID, { ...params })
client.beta.sessions.events.stream(sessionID, { ...params })
```